**Making startup settings reach later commands**

Felipe, a backend developer, keeps reminding Claude to put the same settings in front of every test command. He wants to define them once and have them apply for the rest of the Claude Code session.

`CLAUDE_ENV_FILE` exists for this. It is an environment variable holding a file path, and a hook can write to that file to persist environment variables for shell commands Claude runs later in the session. Hooks are handlers that Claude Code runs at set lifecycle events.

Only four events get the variable: SessionStart, Setup, CwdChanged, and FileChanged. Felipe's first idea, a PreToolUse hook, would have no access, so he picks SessionStart, which runs when a session starts or resumes.

The hook's shell matters too. A hook running in PowerShell doesn't get `CLAUDE_ENV_FILE`, whether it sets `"shell": "powershell"` or uses PowerShell by default on Windows without Git Bash.